**What an omitted `thinking` parameter means: a textbook passage**

Leaving a parameter out of a Claude API request selects a default, and for extended thinking that default has shifted between model versions. Take the plainest request in the Anthropic Ruby SDK, which names the model with a Symbol and mentions neither thinking nor effort:

```ruby
message = client.messages.create(
  model: :"claude-opus-5-6",
  max_tokens: 16000,
  messages: [
    { role: "user", content: "What is the capital of France?" }
  ]
)
```

On Claude Opus 5.6 this call runs with thinking, because thinking is always on for that model, as it is for Claude Sonnet 5.6 and Claude Opus 5.5. Adding `thinking: { type: "adaptive" }` would be equivalent. Neither `{ type: "disabled" }` nor a thinking budget is an option on these three: a budget returns a 400, and disabling returns a 400 whatever the effort. The control that remains is `output_config.effort`, which sets thinking depth and is `medium` when unset.

Claude Opus 5 occupies a middle position. Thinking is on by default, so the same bare request runs adaptively, and effort defaults to `high` instead of `medium`. Thinking can still be switched off on Claude Opus 5, but `{ type: "disabled" }` is accepted only at effort `high` or lower; combined with `xhigh` or `max`, it produces a 400.

Opus 4.8 and Opus 4.7 read the omission the opposite way. On those versions, a request with no `thinking:` argument meant no thinking at all.